A citation returned by the Claude API's citations feature states a location in a source document, and the format of that location follows the document type. PDF citations give a range of page numbers, 1-indexed. Plain text citations give a range of character indices, 0-indexed. Custom content citations give a range of content block indices, 0-indexed, referring to the content list you originally provided.